**Project tag changes and report timing**

A project tag change, such as setting `team` to `legal` on a claude.ai project, can take some hours to reach Claude Enterprise usage and cost reports. Project tags are labels made of a tag key and a value, and systems set them through the Admin API (beta). Anything built on those reports should allow for this delay between making a change and seeing it.